**Q: My first build of the computer-use-demo image from claude-quickstarts took ages. I'm guessing that's a one-time cost and that editing Python source won't trigger it all again. Correct?**

Yes. The demo's `verify` skill, in Anthropic's claude-quickstarts repository, says a cold build of the Docker image takes several minutes, and it names apt, LibreOffice and a pyenv Python compile as the reasons. The `requirements.txt` layer is cached separately, so changes that touch only source files rebuild in seconds. The build command is the same either way, run from the computer-use-demo directory:

```sh
docker build . -t computer-use-demo:verify
```